**What one bad entry does to a delivered Claude Code policy**

A single malformed entry does not discard an organization's whole policy: from v2.1.169, Claude Code reports a validation error and keeps applying every setting that is still valid. Entries that get stripped cannot run, and users are never asked to approve them, because the security approval dialog only looks at what was salvaged. This handling covers a server-managed settings payload that partly fails schema validation.